A supplier who writes "$240 per lot of up to 100 pcs" has given no per-unit figure, so the claude-for-manufacturing plugin stores those words in `as_quoted` and leaves `unit_price` null. The same null applies to a range or to no price at all. First-article and production lead times keep the unit and named start event the supplier gave. These values sit in one entry per requested quantity break, priced or not, and the supplier-bid contract calls the list `breaks`.